`AsyncAnthropic`, the async client of the Anthropic Python SDK, has exactly the same file upload interface as the synchronous `Anthropic` client. When it receives a `PathLike` instance, such as a `pathlib.Path`, it automatically reads the file contents asynchronously, so the calling code only supplies the path.

```python
import asyncio
from pathlib import Path
from anthropic import AsyncAnthropic

client = AsyncAnthropic()


async def main() -> None:
    await client.files.upload(file=Path("/path/to/file"))


asyncio.run(main())
```